**How can I tell in advance whether a given SDK or CLI will work with a vault env var secret?**

Check what the client does with the value. A Claude Managed Agents (beta) `environment_variable` credential works when the client copies the secret verbatim into an outbound request, and puts it in a location (`header` or `body`) that the credential's `injection_location` enables.

The condition exists because the real secret is substituted at egress, as the request leaves, and never inside the sandbox. Code running in the sandbox reads an opaque placeholder from the variable. A client that inspects the credential's format at startup might reject that placeholder, and one that computes a request signature from it produces an invalid signature. This credential type also isn't yet supported with self-hosted sandboxes.